Tomás is rewriting a hospital's scheduling tool and keeps scrolling back through his Claude Code transcript to remember which parts are finished. He would like to see progress at a glance while he works.

Anthropic's Code Modernization plugin offers a live progress pane, in early access, that sits beside the transcript. It shows the map of the code, how far each part has got, the proof verdict of each built module (PROVEN, PARTLY PROVEN or NOT PROVEN) and what to run next. The pane works in any language and for any of the three ways of building: a newer version of the same technology, a rewrite in another one, or a rebuild on a new architecture.

It depends on Claude Code's early-access function hooks, so Tomás starts Claude Code like this:

```
CLAUDE_CODE_ENABLE_FUNCTION_HOOKS=1 claude
```

Without that flag nothing changes.